Task budgets are a beta feature on Claude Platform that a developer uses to hand a model an explicit budget for an agentic loop. They matter when such a loop moves from Claude Haiku 4.5 to Claude Haiku 5.5, because the newer model doesn't have context awareness tags injected the way Claude Haiku 4.5 did. Since those tags are absent, task budgets are the feature to adopt whenever Claude Haiku 5.5 should work against a stated budget.